**Dialogue: raising effort on turn twelve of a Claude conversation**

Two developers are discussing a tutoring app built on the Claude Messages API, which uses prompt caching across long conversations.

**Mara:** When a student asks something hard late in a session, I want more effort for that turn. I planned to change the top-level effort on that request.

**Devin:** That can invalidate the prompt cache, either all of it or part of it. A raw-API probe on a current top-tier Claude model tested this. The full prefix was re-billed on 3 of 3 effort switches. Across 9 continuations at unchanged effort, it was re-billed on none.

**Mara:** I saw a report from one of the first-party product surfaces saying that the cache was kept.

**Devin:** Reports from those surfaces don't transfer to API customers like us, because the serving path differs. A claim of that kind needs an API-side probe before we rely on it.

**Mara:** Then is effort fixed for the whole session?

**Devin:** No. Effort also has a per-message form, and that form keeps the cache. The condition is that the model and the `thinking` setting have to accept it. It holds only for those combinations.

**Mara:** So first I confirm that our model and our `thinking` setting accept per-message effort.

**Devin:** Yes. If they do, use the per-message form for the hard turn. If they don't, a top-level switch on turn twelve risks paying for the prefix again, and we should count that against the benefit. Either way, check afterward that `cache_read_input_tokens` is still nonzero in the responses.